**Q: I'm new to hookify and keep reading that rules are "just markdown with frontmatter." What does the frontmatter of the rm example actually contain?**

Frontmatter is the block of YAML settings between two `---` lines at the top of a markdown file. In the hookify plugin's example rule file `plugins/hookify/examples/dangerous-rm.local.md` (repository anthropics/claude-plugins-official), that block holds five fields:

```yaml
---
name: block-dangerous-rm
enabled: true
event: bash
pattern: rm\s+-rf
action: block
---
```

Read from top to bottom, the fields give the rule the name `block-dangerous-rm`, switch it on with `enabled: true`, tie it to the `bash` event, supply the regular expression `rm\s+-rf` to watch for, and set `block` as the action. Nothing else appears in this example's frontmatter.